Each of the commands below is its own process, which matters for a CI job that authenticates to Anthropic's Admin API by workload identity federation:

```bash
ant beta:organization:workspaces list
ant beta:organization:users list
ant beta:organization:invites list
```

Configured only through environment variables, the job would write a new JWT before every line whenever its tokens carry a `jti` claim (as GitHub Actions tokens do), because the default is to accept such a JWT one time. Carrying the access token across all three commands removes that chore, and an `ant` federation profile does exactly that.